The Zoom Users API handles a user's settings, permissions and profile picture on three paths below `/users/{userId}`, as listed by the partner-built Zoom plugin in Anthropic's knowledge-work-plugins repository. Settings are read with GET and changed with PATCH. Permissions are read with GET. A profile picture is uploaded with POST and deleted with DELETE. The operation ID follows each path.

```
GET    /users/{userId}/settings     userSettings
PATCH  /users/{userId}/settings     userSettingsUpdate
GET    /users/{userId}/permissions  userPermission
POST   /users/{userId}/picture      userPicture
DELETE /users/{userId}/picture      userPictureDelete
```